**Getting a list of skills from the terminal with an Anthropic API key**

With an API key stored in `ANTHROPIC_API_KEY`, one curl command retrieves skills directly from the Claude API. The key is passed as a bearer token in the `Authorization` header, the host is `api.anthropic.com`, and the version header is `anthropic-version: 2026-10-21`. The operation being called is the beta List Skills endpoint, `GET /v1/skills`.

```bash
curl https://api.anthropic.com/v1/skills -H 'anthropic-version: 2026-10-21' -H "Authorization: Bearer $ANTHROPIC_API_KEY"
```